A newer timestamp on Claude Tag's record of a Slack workspace is a signal to read the workspace again, and it is not proof that a setting was edited. Every setting change does advance the timestamp, but so can a change to something that no response contains. One operation that leaves it alone, taken by itself, is attaching or detaching a Bundle. In the Anthropic Terraform provider, this timestamp is the read-only `updated_at` attribute of `anthropic_beta_claude_tag_slack_workspace`.